Claude Mythos 5 is the one model of the Claude API's 14 that isn't listed on bedrock-runtime for leaving a tool call open with `status: "running"`. The remaining models are all there: Claude Mythos 5.1 and 5.2; Claude Fable 5, 5.1, and 5.2; Claude Opus 4.8, 5, 5.5, and 5.6; Claude Sonnet 5, 5.5, and 5.6; and Claude Haiku 5.5. They make up the async tools list for Amazon Bedrock (bedrock-runtime), where the feature requires InvokeModel rather than Converse and isn't offered in AWS GovCloud.